**Q: My PI asked what I'd actually be able to do after the Claude Academy course for scientists. What should I tell her?**

AI Fluency for Scientists (beta) on Claude Academy states three abilities that you should have by the end:

- Getting help analyzing sensitive data without sharing the data.
- Asking for answers you can check, meaning answers with the code, assumptions and sources shown.
- Handing off a whole workflow, and testing whether you can trust the result.

The course targets working life scientists (bench, computational or clinical), needs no AI experience, and teaches these skills largely through hands-on exercises in Claude over about 3 hours.